The documented example of `anthropic_beta_spend_limit`, a resource in the Anthropic Terraform provider, caps one member's metered spend at $500.00 per month. Its `amount` is "50000" (cents, for USD billing), its `scope` is a `user` block holding a sample user ID, and its `period` is "monthly".

```terraform
resource "anthropic_beta_spend_limit" "example_beta_spend_limit" {
  amount = "50000"
  scope  = { user = { user_id = "user_01WxYzAbCdEfGhJkMnPqRsTu" } }
  period = "monthly"
}
```